**The MCP Inspector development loop**

The MCP Inspector, the browser-based testing tool in the Python SDK for the Model Context Protocol (MCP), creates an efficient development loop with four parts:

- Make changes to the MCP server code.
- Test individual tools through the inspector.
- Verify the results without needing a full application setup.
- Debug issues in isolation.

A developer repeats these steps as the server takes shape.